**Who supplies the rest of the EFS setup steps?**

*I assumed EFS on Claude Platform on AWS was self-serve from start to finish. Terms are accepted, so I've scheduled the remaining setup for tomorrow morning. Any reason not to?*

There is one: that work depends on your Anthropic account team. Once the Enterprise Frontier Safeguards (EFS) terms are accepted on Claude Platform on AWS, you ask the account team for the remaining setup steps. Having the steps in hand isn't the signal to begin, either. Start them only after the team confirms that your organization can offer EFS to your customers. Schedule the work around that confirmation instead of the date the terms were accepted. Companies on Claude Models on Google Cloud (Anthropic managed) follow the same order.